A `server_tool_use` block, which records a call to a tool that the Claude API itself runs, streams in the normal server-sent events (SSE) flow. When Claude calls the tool directly, the block arrives the way a client `tool_use` block does: first a `content_block_start` event, then `input_json_delta` events. The tool's result block is different, as it comes complete in a single `content_block_start` event and has no deltas.